**Q: A colleague mentioned an option for secret references on the Claude Tag custom connector form. When is it supposed to show up?**

The option is a checkbox labeled **Use secret references from your self-hosted agent proxy**. A secret reference points to an entry in the proxy's secrets file. The checkbox appears when all of these are true:

- One of your organization's self-hosted environments has an Agent Proxy key that isn't revoked or expired.
- You have permission to manage your whole organization.
- You are adding a credential to a bundle or replacing a bundle credential's secret.

When the box is missing, don't type a reference into the value field, because the form saves it as the secret itself.